**Q: Is it fine to rotate through different slices of my Claude app's eval from round to round so each one costs less?**

A: Not as a default, and never without telling whoever approved the spend. An eval hill-climb is the loop of changing something in a Claude-powered app, rerunning a fixed eval and repeating, and each round should run the same set of cases. That holds whichever budget lever was picked: fewer rounds, fewer reps, a cheaper judge model, or a trim to the most discriminating cases. If the agreed plan was a trimmed set, that same trimmed set runs in every round. Silently subsetting the cases to squeeze under a spending limit is not acceptable. When money is short, raise it and agree on a lever openly.